`requestAnimationFrame` is what the build-dashboard skill recommends for coordinated chart updates in a dashboard. The skill, part of the data plugin in Anthropic's knowledge-work-plugins repository, lists it among its guidelines for DOM performance, the DOM (Document Object Model) being the page's tree of elements. Alongside it sits a rule for filter changes: avoid rebuilding the entire DOM, and update only the elements that changed.